**Our current agent is pinned to `claude-opus-4-5-20251101`. Do we have to upgrade the model before moving to Claude Managed Agents?**

You don't, because that ID is supported. Claude Managed Agents (beta) works with these models:

- Fable: `claude-fable-5-2`, `claude-fable-5-1`, `claude-fable-5`
- Mythos: `claude-mythos-5-2`, `claude-mythos-5-1`, `claude-mythos-5`, `claude-mythos-preview`
- Opus: `claude-opus-5-6`, `claude-opus-5-5`, `claude-opus-5`, `claude-opus-4-8`, `claude-opus-4-7`, `claude-opus-4-6`, `claude-opus-4-5-20251101`
- Sonnet: `claude-sonnet-5-6`, `claude-sonnet-5-5`, `claude-sonnet-5`, `claude-sonnet-4-6`
- Haiku: `claude-haiku-5-5`, `claude-haiku-4-5-20251001`

The model goes in the `model` field of the agent definition, so you can carry your existing ID across when you create the agent. Copy the IDs exactly. Two of them, `claude-opus-4-5-20251101` and `claude-haiku-4-5-20251001`, include a date suffix, and the others on the list have none.